**Runbook: an `ant` admin login on a machine that routes through a gateway**

Use this when `ANTHROPIC_BASE_URL` names a proxy or gateway and you need the privileged `org:admin` OAuth scope for Claude API organization administration. It requires `ant` 1.39.0 or later. A profile is a named set of config and credentials, and the active profile is the default one.

1. Record the current state. The active profile is marked with `*`.

```sh
ant profile list
```

2. Log in. `--admin` adds `org:admin` to the scopes that a login already requests, so other commands keep working; the exception is a profile that already stores `org:admin` alone. `--base-url` keeps this login off the gateway.

```sh
ant auth login --profile admin --admin --base-url https://api.anthropic.com
```

3. Correct the stored host. A profile that existed before keeps the base URL from its first login.

```sh
ant profile set base_url https://api.anthropic.com --profile admin
```

4. Remove the gateway variable from every command that uses the profile, so that the privileged token never reaches the gateway.

```sh
env -u ANTHROPIC_BASE_URL ant --profile admin models list
```

5. Switch back. Step 2 named `admin`, and naming a profile at login activates it. Activate the profile that was starred in step 1. If nothing was starred, or `admin` itself was, choose another profile from that list.

```sh
ant profile activate <profile>
```

6. Use this fallback only when no other profile exists to activate. It deletes every profile and credential, which stops the privileged one from staying active.

```sh
env -u ANTHROPIC_BASE_URL ant auth logout --all
```